# FAQ: plugin sources and marketplace sources in Claude Code

**What is the difference between the two?**
A plugin source is the `source` of an entry in `marketplace.json`, and it says where Claude Code fetches that single plugin. A marketplace source is a separate object that says where Claude Code fetches the marketplace file. You write one in settings, or Claude Code builds one when you run `claude plugin marketplace add`.

**Why does `source` appear twice in an entry?**
Unless the value is a relative path string, it is an object, and that object's own `source` key names the type, as in `"source": { "source": "github", "repo": "your-org/formatter" }`. The available plugin types are relative path, `github`, `url`, `git-subdir`, `npm`, `archive`, and `command`.

**Can I write `"source": "git"` for a plugin?**
No, `git` is valid only as a marketplace source. A plugin in an arbitrary git repository uses `url`.

**Does `url` mean the same thing in both places?**
It does not. For a plugin, it identifies a git repository. For a marketplace, it is a direct link to a `marketplace.json` file.

**Which names work where?**
The names `url`, `github`, and `npm` exist on both sides. Three types, `git-subdir`, `archive`, and `command`, are for plugins only.

**How does an `npm` plugin source behave?**
Its fields are `package`, `version`, and `registry`, and it refers to an npm registry package or a tarball link. Your npm client does the fetching, and the contents are unpacked with no install scripts run.

```json
{ "name": "formatter", "source": { "source": "npm", "package": "@your-org/formatter" } }
```